**New vs Inherit in Claude Tag version: isn't Inherit only about which version the channel runs?**

It covers more than the version. **New** runs Claude Tag in the Slack workspace or channel, with bundles, skills, and custom instructions applied. **Inherit** takes the parent's value, and choosing it wipes the workspace's or channel's own setting completely. From then on, the parent also decides whether Claude is on or off there, so a channel set to **Inherit** follows its parent when the parent is turned off.

**Inherit** isn't offered on the **Slack** page. You'll find the **Claude Tag version** setting on a workspace's or channel's **Advanced** tab, on the Enterprise plan or in a Team organization that has per-workspace and per-channel controls.